Mei runs a community choir. She wants to generate a fresh printable programme from a script, and she also needs the lyrics out of some scanned song sheets. The quick reference table of the `pdf` skill in the research-agent demo of anthropics/claude-agent-sdk-demos gives a separate tool for each job.

For creating PDFs, it names reportlab as the best tool, using either Canvas or Platypus. Canvas draws at given coordinates:

```python
from reportlab.lib.pagesizes import letter
from reportlab.pdfgen import canvas

c = canvas.Canvas("hello.pdf", pagesize=letter)
width, height = letter
c.drawString(100, height - 100, "Hello World!")
c.save()
```

Platypus, imported from `reportlab.platypus`, builds a document from a list of items such as `Paragraph`, `Spacer` and `PageBreak`.

For the scans, the table names pytesseract as the best tool for OCR (optical character recognition), with one condition: the scanned PDF must be converted to images first.